For a year, a podcast network's Claude assistant picked the show-notes procedure whenever a producer asked for show notes. Last week someone added a package described as "helps with anything about episodes." Show-notes requests now go to the newcomer, although nobody edited the older procedure.

Both packages are Agent Skills, each with a name and description as its metadata. The check that catches this problem is coexistence evaluation, which asks whether adding one Skill degrades the others. The typical failure is the one seen here: the new Skill's description is too broad, so it steals triggers from existing Skills.

Running the new Skill alone does not answer that question. The network should load it beside its existing Skills, replay the show-notes queries, and withhold approval if they are diverted. The remedies are to narrow the description or to consolidate the Skills that overlap.